**Where's the cutoff? Across Opus, Sonnet and Haiku, which versions retain prior-turn thinking on the Claude API?**

Each family has its own line. For Opus, the Claude API keeps previous turns' thinking blocks by default starting with Claude Opus 4.5 and on all later Opus models. For Sonnet, retention starts with Claude Sonnet 4.6 and continues on later Sonnet models. For Haiku, Claude Haiku 5.5 keeps them. Below those lines the API strips the blocks automatically when you pass them back: that covers Opus models before 4.5, Sonnet models before 4.6, and every Haiku model through Claude Haiku 4.5. On the models that keep the blocks, they count toward the context window like any other input tokens.